# True or false: operating a self-hosted Managed Agents environment

These statements test knowledge of Claude Managed Agents (beta) with `config.type: "self_hosted"`, where a worker on your infrastructure claims work items from Anthropic's queue and runs the agent's tools.

**"The environment key authenticates the queue's `stats` and `stop` calls."**
False. Both are control-plane calls that use `x-api-key` and the `managed-agents-2026-04-01` beta header.

**"The worker host is a good place for a queue-monitoring script."**
False. The script needs the API key, and `ANTHROPIC_API_KEY` set on the worker host exposes an organization-scoped credential to agent tool calls. Run such scripts elsewhere.

**"Queue statistics are available through the SDK, REST and the CLI."**
True. `client.beta.environments.work.stats(environment_id)`, `GET /v1/environments/{id}/work/stats` and `ant beta:environments:work stats` return an object of type `work_queue_stats` with `depth`, `pending`, `oldest_queued_at` and `workers_polling`.

**"Stopping a work item takes only the work ID."**
False. The environment is named too: `client.beta.environments.work.stop(work_id, environment_id=)` in the SDK and `POST /v1/environments/{id}/work/{work_id}/stop` over REST. The CLI command is `ant beta:environments:work stop`, and the result is `work.state`.

**"The API emits OpenTelemetry spans for tools that run in my sandbox."**
False. Those spans come from the SDK environment worker (Python, TypeScript, Go), in its own process, beneath one `anthropic.environment.work` span per work item. They appear only after a tracer provider is registered in that process and the sandbox can reach the tracing backend.

**"Killing a worker can break a later memory store mount."**
True. The killed worker can leave a directory behind, and the log then shows `something already exists at the memory store's path`. Removing the named directory clears the error, at the cost of any unsynced edits inside it.